An engineering manager has several teams that all want to add features to one AI product, and she is curious how another company intends to organize that work. Anthropic's case study describes Grab's intentions for its Merchant AI Assistant, the Claude-powered advisor for Grab's merchant partners. Grab sees Claude as the long-term foundation of its merchant support ecosystem. At the time of the case study, the company planned to expand the Assistant's capabilities and to streamline development through standardized infrastructure, so that multiple engineering teams could contribute innovations more efficiently. Grab was also exploring what the case study calls MCPs for its backend infrastructure, with the aim of accelerating new feature implementation across teams. These were plans and an exploration, so she should not read them as finished work.